**Three jobs of CREparser Lease Abstraction compared**

CREparser Lease Abstraction, a connector for Claude, does three kinds of lease work. They differ in what is examined and in what the result contains.

| Job | What is examined | What comes back |
|---|---|---|
| Lease abstract | One attached lease | A summary of terms: parties, premises, rent and escalations, expenses, deposit, renewal, termination, assignment, holdover and more |
| LOI check | A letter of intent (LOI) or term sheet, set against the signed lease | Flags on deviating terms and on rights or obligations that the lease adds |
| Consent sweep | A portfolio of leases | The leases that need the landlord's consent for an asset sale, merger or change of control, with the deciding clauses |

The abstract describes a single document. The LOI check is a comparison between two documents, and CREparser's marketplace listing says that it reports two sorts of finding: every term that deviates, and every right or obligation that the lease adds and the LOI never mentioned. The consent sweep has the widest reach, because it asks one question about landlord consent of many leases and returns the clauses that settle the answer.

Three pairs of tool names line up with these jobs, each pair having one validate tool and one show tool:

- `lease_validate_abstract` and `lease_show_abstract`
- `loi_validate` and `loi_show`
- `consent_validate` and `consent_show`